The Bajaj Finance connector for Claude, which links Claude to a user's Bajaj Finance account, provides 11 tools, the named operations Claude can call through it. Its Claude marketplace listing gives them in this order:

- `customer_details`
- `customer_relations`
- `emi_card_details`
- `loan_dues`
- `loan_flexi`
- `loan_summary`
- `product_constraints`
- `product_faq`
- `product_info`
- `product_master_list`
- `show_emi_card`

The connector as a whole is read-only.